**I'm new to OpenTelemetry export with Anthropic. In Terraform, how can I tell whether a destination's spans are metadata only or carry content too?**

Read `traces.content_mode` from the `anthropic_telemetry_destination` data source in the Anthropic Terraform provider. You look a destination up by its `destination_id`, which has the form `tdst_...`, and `content_mode` comes back as a String that says what the exported spans contain. It has two available values, "metadata_only" and "content". The word content, as the neighboring `traces.max_content_bytes` field defines it, means model prompts and responses, and tool inputs and outputs. Because `content_mode` is read-only in this data source, it reports the destination's setting and does not set it.